**Last month our Claude code execution usage showed run time, and a teammate's project showed only tokens. Why would two projects be charged differently?**

Check whether your teammate's requests include a web tool. The code execution tool, which lets Claude run code in a container, has two billing modes on the Claude API. A request that also includes `web_search_20260209` (or later) or `web_fetch_20260209` (or later) pays nothing extra for code execution calls, only the standard input and output token costs. A request with neither of those tools is billed by execution time, and that time is tracked separately from token usage. The tool version matters: the free mode starts with the `20260209` versions of web search and web fetch. Web search still has its own per-search charge.